**I just came across the Browser Use plugin in the Claude plugin marketplace. I'm assuming it's really only a scraping tool for pulling data off pages. Have I got that right?**

No, scraping is only one of the uses named for it. According to its marketplace listing, Browser Use, a plugin that gives Claude a real browser, is meant for any task that involves a website or web app. The listing says to use it "whenever a task involves a website or web app" and then names six kinds of work: browsing, scraping and data extraction, filling forms, testing sites, taking screenshots and automating web workflows. By that description, asking Claude to complete a web form or capture a screenshot of a page fits the plugin's intended use just as data extraction does.